Touring crew at a theater company attach lighting plots from laptops backstage and from phones on the bus. Their developer asks whether screening works only in a web browser.

File checks, in beta for Claude Enterprise, send covered claude.ai uploads to the organization's AI security server, and coverage includes Claude Desktop and the mobile apps. Among member attachments, they cover files attached in a chat (including a chat in the unified Claude experience) or in a project, and files attached from a connector that are stored as files, such as images.

There are exceptions. A plain text or code file that the app reads itself goes as message text and gets no file check. The new version of projects isn't checked, or isn't always checked. Any upload type that isn't listed as covered might not be checked either.